**Self-test: five situations on the Claude Files API (Anthropic C# SDK)**

Decide on an answer before reading the one given. `ExpiresInSeconds` is the property of `FileUploadParams` that sets when an uploaded file expires.

**1. Of 600, 3,600, 86,400 and 8,000,000, which are permitted values for `ExpiresInSeconds`?**
Only 3,600 and 86,400. The range of whole seconds runs from 3,600 (1 hour) through 7,776,000 (90 days), so 600 is too small and 8,000,000 too large.

**2. A file is uploaded at 09:00 with `ExpiresInSeconds = 3600`. The first message that references it is sent at 10:30. What happens?**
The message fails. The hour was measured from the upload at 09:00, so the file had already expired. Extending the value in the meantime was not possible, because it cannot be altered after upload.

**3. A teammate describes that expiry as a guarantee of deletion. Is the description accurate?**
It is not. Expiry does not serve as a guaranteed-deletion control, and the File expiration topic in Anthropic's Files API documentation on platform.claude.com should be read before depending on it for data handling.

**4. A project pinned to an SDK version earlier than 12.41.0 plans to call `client.Files` without a beta header. What comes first?**
An upgrade to 12.41.0 or later. With the Files API out of beta, older code should also leave `files-api-2025-04-14` behind.

**5. What is missing here?**

```csharp
using var download = await client.Files.Download("file_011CNha8iCJcU1wXNR6q4V8w");
await using Stream body = await download.ReadAsStream();
await using FileStream target = File.Create("output.csv");
```

Nothing transfers the content yet. The closing statement is `await body.CopyToAsync(target);`.